A developer at a wedding photography studio writes shell scripts that call Claude to draft gallery captions. She wants to pipe the key from her password vault into Anthropic's `ant` CLI, and she had planned to pipe the request body in too.

In `ant` v2.0.0, `--api-key-stdin` reads an API key from standard input:

```bash
op read op://vault/anthropic/api-key | ant --api-key-stdin models list
```

Her second plan conflicts with the first. `--api-key-stdin` and its counterpart for authentication tokens, `--auth-token-stdin`, each read all of standard input, so a command that uses either one takes its request body from flags.

There are other routes. An API key can also come from the `ANTHROPIC_API_KEY` environment variable or from `ant auth login`, and an authentication token can also come from `ANTHROPIC_AUTH_TOKEN`.